Structured outputs carry their format over to fallback attempts in the Claude API's server-side fallback beta. Under `server-side-fallback-2026-07-01`, a `null` `output_config` or `format` on a `fallbacks` entry clears it:

```json
{"model": "<permitted fallback model>", "output_config": {"format": null}}
```

Under `server-side-fallback-2026-06-01`, an entry's `output_config` with no `format` clears it. A request with a schema might get no fallback. After a refusal partway through a stream, unfinished JSON can come before the `fallback` block, so read the last `text` block.